**My logging code records the file names of downloads and the console output from Claude's browsing sessions. Can I trust those values, since they come through my own driver?**

Passing through your driver doesn't make them trustworthy, because they still originate with the page. For the browser toolset in the Claude Python and TypeScript SDKs (beta), the rule is to treat everything a page returns as untrusted. That includes:

- page text
- screenshots
- console entries and network entries
- tab titles
- download names

Both of your values are on that list, so handle them as you would any outside input. The same caution applies when a `confirm` approval callback shows a person the page's URL and the call's input: escape every character outside printable ASCII first, because both can carry text from the page.